A developer of a car-dealership chat widget has linked a first dealer group so that it pays for its own Claude usage. The tokens come back, but no refresh token is among them. Nothing is broken. In Linked billing, part of the Claude Platform OAuth beta, the standard scope is `billing:attribution`, and that scope alone doesn't produce a refresh token. Getting one takes two changes: turn on **Offline access** for the app, and ask for both scopes in the pushed authorization request that the back end sends to `auth.claude.com`.

```python
"scope": "billing:attribution offline_access",
```

Not every app needs this. Whether a refresh token is required depends on how the back end bills, so the developer should settle that first. Adding `offline_access` for a dealer group that is already linked replaces its earlier connection with a new one. Parameters can change during the beta.